"Give AI the context and goals it needs" is a part of AI Fluency for Scientists (beta) on Claude Academy. It shows what an AI needs to know to be helpful and how to make that context persist between sessions, since AIs tend to give generic answers without context about one's work. Learners end with an AI that already knows their research, methods and goals, plus five experiments to try with it.